**Managing the input side of a Messages API request**

A call to Claude's Messages API has two token quantities: input tokens, which you send, and output tokens, which Claude generates. On November 20, 2024, Anthropic began limiting them separately, dropping the tokens per minute rate limit in favor of input tokens per minute and output tokens per minute limits. An application that sends long prompts and receives short answers therefore has good reason to study its input closely.

Measurement comes first. Token counting, added on November 1, 2024, reports how many tokens a message contains before you send it. The Token counting API shed its beta header requirement on December 17, 2024.

Reuse comes second. Prompt caching stores prompt content so later requests can use it again. When it became available without a beta header on December 17, 2024, Anthropic stated savings of up to 90 percent in cost and up to 80 percent in latency. Both numbers are ceilings, and the price of a cache read differs by model, so one figure does not describe every model.

Caching became simpler on January 15, 2025. From that date, setting a cache breakpoint (the marker you place in a prompt for caching) caused the API to read automatically from the longest prefix cached earlier. That release carried one unrelated change as well: Claude's response could be prefilled, meaning you supply its opening text, in requests that use tools.